**Having Claude craft instructions for itself**

Asking Claude to write its own instructions is a technique Anthropic suggests for model transitions. The user asks Claude to review some of the conversations they have most appreciated, and then to craft instructions for itself based on those conversations. It is meant for people who are adapting to a new Claude model after a deprecation and are not sure how to describe the qualities they are looking for.